**Install commands for the Claude Science Linux sandbox dependencies**

The Linux sandbox dependencies of the Claude Science desktop app, which has closed, install through each distribution's package manager:

```bash
# Ubuntu or Debian
sudo apt-get update && sudo apt-get install -y curl bubblewrap socat
# Fedora or RHEL
sudo dnf install -y curl bubblewrap socat
# Arch
sudo pacman -S curl bubblewrap socat
```

Bubblewrap must be version 0.8.0 or later. Ubuntu 24.04's repositories carry a new enough release, and Ubuntu 22.04's don't. Whatever the distribution, run `/usr/bin/bwrap --version` and check the result before starting Claude Science.